**Getting an inventory of an organization's MCP tunnels**

Priya runs the platform team at a logistics company. Before a quarterly review she wants to see which tunnels her Anthropic organization has, and a colleague hands her an old script that calls `GET /v1/organizations/tunnels`.

That path is the List Tunnels endpoint of the Anthropic Admin API. It lists the MCP tunnels that belong to the caller's organization, so the script answers her question. The endpoint is deprecated, however. It is superseded by `/v1/tunnels` on the Claude API and will be removed after a migration window.

Priya can keep running the old script during that window, since existing integrations continue to work until then. For a report that she means to run every quarter, the lasting choice is `/v1/tunnels`, the endpoint that new integrations should use.